**Q: How many methods in `StorefrontBackend`?**

`StorefrontBackend`, the class a deployment implements to connect the anthropics/commerce-agents shopping agent to its systems, has 11 abstract methods. It is defined in `shopping_agent/backend.py`, and the methods fall into six groups:

| Group | Abstract methods |
|---|---|
| Catalog | 2 |
| Cart | 4 |
| Preferences | 1 |
| Orders | 2 |
| Policies | 1 |
| Fulfillment | 1 |

Three further methods come with default implementations: `get_account_context`, `get_disclosure` and `checkout_handoff`. A working storefront backend therefore has to supply the 11 abstract methods, while those three already have behavior defined in the base class.